Permanently closing out Anthropic's use of an Amazon S3 bucket takes a deliberate, irreversible step in the Enterprise Frontier Safeguards (EFS) beta. After the last workspace stops using the customer-owned bucket, its status reads **Draining**, and the step that finishes the job is deleting its storage destination. No undo exists afterward. Platform rules prevent some organizations from deleting the destination, and those organizations should speak with their Anthropic account team before they take away Anthropic's access.